**One `save(path, text)` helper for all memory writes?**

*Senior backend dev, wrapping the Python SDK's memory store calls for Claude Managed Agents. Can a single path-keyed helper cover both new and existing memories?*

Not with one underlying call, because the two writes identify their targets differently. `memories.create` makes a new memory and is addressed by path. `memories.update` changes an existing memory and is addressed by its `mem_...` ID; a `path` given to it is the new location for a rename.

```python
client.beta.memory_stores.memories.create(store.id, path="/team/hours.md", content="Open 9 to 5.")
client.beta.memory_stores.memories.update(mem_id, memory_store_id=store.id, content="Open 8 to 4.")
```

Your helper therefore needs the ID before it can edit. Creating at an occupied path returns `409` (`memory_path_conflict_error`) with a `conflicting_memory_id`, which identifies the memory already there. These calls are in public beta (`agent-memory-2026-07-22`, set automatically by the SDK).